The `<!-- AGENT: anomalies -->` block is a placeholder in the HTML template of Anthropic's session-report skill for Claude Code. The skill tells Claude to fill it with 3–5 one-line findings about the user's usage. Wherever possible, figures are expressed as a percentage of total tokens, and the total is computed from two fields of the analyzer's JSON:

```
total = overall.input_tokens.total + overall.output_tokens
```